# Interview practice: explaining the Message Batches API aloud

These prompts come with short spoken answers about the Message Batches API, which processes large volumes of Messages requests asynchronously.

**"Sell me on batches in one sentence."**
All usage costs 50 percent less than at standard API prices, and that covers input tokens, output tokens, and any special tokens alike.

**"My live chat product is near its Messages API rate limits. Will a big nightly batch push it over?"**
It will not, because usage of the Message Batches API does not affect rate limits in the Messages API. Batches have limits of their own in two forms: one based on HTTP requests, and one on the number of requests in need of processing.

**"What do I give up in features?"**
Very little. Nearly everything in the Messages API is supported, including most beta features. The unsupported parameters are `stream`, `speed`, `fallbacks`, `server_timeout_minutes`, and `max_tokens: 0`. Async tools are unavailable in batches too.

**"Every request shares one long style guide. Can I cache it?"**
Prompt caching works with the Message Batches API, and its discount can stack with the batch discount. Cache hits are best-effort, though. Requests in a batch run asynchronously, possibly at the same time and in any order, so a hit is never promised. Including identical `cache_control` blocks in every request raises the likelihood.

**"So can I budget as if every request hits the cache?"**
No. The 50 percent batch discount applies to all usage, whereas savings from caching depend on hits that are not guaranteed.